**Working backward: recovering activity fields from a stored OCSF event**

An investigator has only a stored Open Cybersecurity Schema Framework (OCSF) 1.6.0 event and wants the values of the Compliance API Security posture activity behind it. The relevant excerpt, with sample values, is this:

```json
{
  "time": 1794495872517,
  "metadata": {
    "event_code": "org_security_control_attestation_updated",
    "original_time": "2026-11-12T15:04:32.517208Z",
    "logged_time": 1794495910000,
    "tenant_uid": "91012d09-e48b-438e-a489-1bebfd8fa6f9"
  },
  "entity": {
    "type_id": 99,
    "type": "Security control attestation",
    "uid": "mdm_chat_required_organization",
    "data": { "status": "completed" }
  },
  "unmapped": { "organization_id": "org_01JuY4bkwkH1x4PodBJaWmh2" }
}
```

1. **`created_at`.** Read it from `metadata.original_time`, which is the untouched string. `time` comes from the same field but was converted to epoch milliseconds and truncated, so the digits `208` are gone.
2. **Storage time.** `metadata.logged_time` has no counterpart in the activity. It is the pipeline's `stored_at` moment in epoch milliseconds, here 37,483 ms after `time`.
3. **Organization.** `metadata.tenant_uid` gives back `organization_uuid`, and `unmapped.organization_id` gives back `organization_id`.
4. **`control`.** This is `entity.uid`. The neighboring `type_id` of `99` (Other) and `type` of `Security control attestation` are constants that the mapping adds.
5. **`review_date`.** The attestation's end date would sit in `entity.data.review_date`. The attribute is missing here, which means that the field was absent or `null`.
6. **`status` and `previous_status`.** The first is `entity.data.status`, here `completed`. The second would be in `unmapped.previous_status`.

The investigator should not look for the attestation's value in `status_id` or in a pass or fail field. The mapping forbids putting it there, since an attestation records a person's statement about a control rather than a check result.